Telemetry in Claude Desktop on third-party (3P), the deployment mode that routes inference through an organization-configured provider, consists of crash reports and product analytics. It is sent to Anthropic by default, contains no prompt or response content, and can be fully disabled via managed configuration. Data handling at the inference endpoint depends on the provider that the organization configures.